**What earlier versions of Claude for M365 did differently**

Three behaviors of the Claude for M365 add-in changed over time, so recollections of older versions can be misleading.

*Expiry on uploaded files.* With a Claude account sign-in, and unless code execution is off, attached files are uploaded to Anthropic. Until September 15, 2026, the add-in set no expiry on those uploads. On that date it started setting one. The current period is 28 days from upload, where Anthropic accepts an expiry for the user's organization.

*Icon search in PowerPoint.* Older versions let Claude search Microsoft's icon library in third-party platform deployments too, meaning those that use the organization's own Vertex AI, Bedrock, Azure, or gateway endpoint. Icon search is now unavailable in those deployments.

*The Outlook writing style guide.* Claude for Outlook once built this guide from sent mail without asking the user. A guide left from that period is handled in one of three ways. If the chat pane can tell that it belongs to the current user, the user is asked to choose between using it and deleting it, and no mail is read for either choice. If ownership cannot be established, as happens after edits to the Voice pattern or Notes lines, the text remains in the Writing style field, is held back from requests, and Settings reports this. The third case reverses that outcome: once enough of the guide's labelled lines have been removed, what is left counts as the user's own writing and is sent with chat requests.